**The `settings` body parameter of Update Slack Channel**

`settings` is the body parameter of Update Slack Channel, the beta Claude API endpoint `POST /v1/organizations/claude_tag/slack_channels/{id}`. Its type is `BetaClaudeTagSettingsUpdate`, and it holds the Claude Tag settings to change on the Slack channel. A body with an empty `settings` object looks like this:

```json
{
  "settings": {}
}
```

Settings omitted from the object remain as they were.